Claude's inline literature map, a diagram of argument clusters and the tension lines between them drawn within a conversation, is most useful once a reader has gone through many papers and lost the overall shape of the debate. Each paper may have made sense alone. The map addresses the questions that become hard across the whole set: which papers build on each other, which are in tension, and what each camp takes for granted.